**Q: For prompt-requested JSON I've always sliced from the first `{` to the last `}`. Any reason that fails on Claude Sonnet 5.5? Some of my outputs are one record per line, too.**

That slice can capture too much. Claude Sonnet 5.5 occasionally writes a draft ahead of its final JSON, and a first-to-last range would contain both. In the `text` blocks of the Claude API response, try parsing at each `{` or `[`, skip to the end of every value that parses, and keep the last one.

Line-per-record output needs one adjustment. When the answer is several JSON values in sequence, keep the final run of values that have nothing between them except spaces, commas or line breaks.